# Decision Guide: Language Settings for Zoom Live Transcription on Windows

Live transcription in the Zoom Meeting SDK converts speech to text automatically and can translate it. Its language settings are methods of `IClosedCaptionController`, the SDK's caption interface. This guide draws on the Windows example in the Zoom plugin from anthropics/knowledge-work-plugins.

**What language is spoken in the meeting?** Pass its ID to `SetMeetingSpokenLanguage(int)`. English is 0. For any other language, the example advises calling `GetAvailableSpokenLanguageList()` to see every option.

**Should the transcript be translated?** If it should, give the target language's ID to `SetTranslationLanguage(int)`, where 1 selects Chinese. If it should not, pass -1, which disables translation.

**Does the app need the words as they were spoken?** Calling `EnableReceiveSpokenLanguageContent(true)` enables receipt of the original spoken-language content.

For an English meeting translated into Chinese with the original content enabled, the example uses these values on its controller pointer, checking each result against `SDKERR_SUCCESS`:

```cpp
err = g_captionController->SetMeetingSpokenLanguage(0);
err = g_captionController->SetTranslationLanguage(1);
err = g_captionController->EnableReceiveSpokenLanguageContent(true);
```

**Which features are available?** The controller has seven availability checks, all printed by the example's `checkTranscriptionFeatures()` function. Three concern language:

- `IsMultiLanguageTranscriptionEnabled()`
- `IsTextLiveTranslationEnabled()`
- `IsReceiveSpokenLanguageContentEnabled()`

The other four concern captions and transcription in general:

- `IsCaptionsEnabled()`
- `IsLiveTranscriptionFeatureEnabled()`
- `IsMeetingManualCaptionEnabled()`
- `IsRequestToStartLiveTranscriptionEnabled()`